The MCP Governance Working Group does not resolve maintainer disputes or interpersonal conflicts that fall outside the Code of Conduct. Version v0.1 of its charter places these explicitly out of scope for the Model Context Protocol project's group. Scoping a possible escalation path is a candidate future deliverable, but claiming the conflict-resolution role itself is not a candidate.